On models such as Haiku 5.5, the Fable models, Sonnet 5 and later, and Opus 4.7 and later, Claude in Claude Code doesn't have to think on every step: simple prompts can get quicker replies, and harder steps get more reasoning. To influence how much reasoning Claude emits before responding, known as extended thinking, adjust the effort level, which is the primary control on these models. This per-step behavior is called adaptive reasoning.